**Tightening inbound message handling for one Claude Code project**

A project can be stricter about messages from other Claude Code sessions than the value in your managed settings, your `--settings` flag, or your user settings, but it cannot be looser. If managed settings say `"accept"` and a project's `.claude/settings.local.json` says `"refuse"`, the refusal wins, because a stricter local value outranks both managed settings and `--settings`. The key that follows this rule is `crossSessionInbound`, which may appear in user, project, local, or managed settings files.